**`CLAUDE_CODE_DISABLE_BACKGROUND_TASKS=1` and backgrounded commands**

`CLAUDE_CODE_DISABLE_BACKGROUND_TASKS=1` turns off all background tasks in Claude Code, and it is the way to avoid a side effect of version 2.1.352. That release moves commands over a minute old to the background when a subagent has a message. It does so on Bedrock, Vertex and Foundry, or with telemetry off, but not in `claude -p` or on self-hosted runners. For a command moved this way, `PostToolUse` hooks see an empty success with no output.

```
CLAUDE_CODE_DISABLE_BACKGROUND_TASKS=1
```